**Q: The service I want to hook up to Claude only hands out API keys, with no OAuth login. Can I still add it as a custom connector, and how is my key kept?**

Yes, you can add it. A custom connector links Claude to a remote MCP (Model Context Protocol) server, and OAuth isn't the only way to authenticate. Some connectors use an API key or another fixed credential in place of OAuth, and some use one in addition to OAuth. When you add the connector, choose "API key" under Sign-in method and paste the key. Claude stores these values encrypted, like other connector credentials. On Team and Enterprise plans, everyone who uses the connector shares that one credential, so pick a key limited to what members should access.